The `write` tool and the `bash` tool are the two ways an agent in Claude Managed Agents (beta) can create output files. One of them must be enabled for the agent to put anything in `/mnt/session/outputs/`, the cloud sandbox directory whose contents the Files API captures for later listing and download. Either tool is enough, and both are not required together.